**Q: Since it sits in the earnings-reviewer plugin, I assume the model-update skill in anthropics/financial-services only handles quarterly results. Correct?**

No, an earnings release is only one of five update triggers. Step 1 of the model-update skill, "Identify What Changed", has Claude determine which type applies:

- **Earnings release:** there are new quarterly actuals to plug in.
- **Guidance change:** the company updated its forward outlook.
- **Estimate revision:** the analyst is changing assumptions based on new data.
- **Macro update:** interest rates, FX (foreign exchange) or commodity prices changed.
- **Event-driven:** this covers M&A (mergers and acquisitions), restructuring, a new product or a management change.

A move in interest rates or a change in management therefore fits the workflow just as a reported quarter does.